A recipe app's agent checks cooking times online. The editors want it to read only two trusted sites, and they've seen very long pages come back whole. So far their only control is a request in the prompt.

A self-hosted Claude Managed Agents server offers settings for both wishes. `web_tools.allowed_domains` names the only domains agents can read through the web tools, `web_search` and `web_fetch`, and each entry covers its subdomains. The opposite approach is `web_tools.blocked_domains`, the domains no agent can read. Choose one of the two lists, not both.

For page length, `web_tools.max_content_tokens` sets the most tokens of one fetched page that `web_fetch` returns to the model. It has no default.

```yaml
web_tools:
  allowed_domains:
    - example.com
    - example.org
  max_content_tokens: 20000
```

Here `recipes.example.com` is readable as well. Setting these keys also makes `web_tools.enabled` default to `true`.